A paraplanner drafting talking points for a nervous client finds a platform result showing how the holdings respond to a severe market shock. She worries that the client will read it as a prediction of losses.

Anthropic's Claude for Financial Advisors plugin addresses this in its platform-analytics rules, which cover findings that a connected platform computes about a portfolio. They say: "Scenario results are hypothetical shocks, not a forecast." Each stress-scenario result is a shock that the platform applied to the holdings it analysed. Claude is told to say so plainly wherever it reports such results, so the statement goes with each place they appear. It is also told never to present one as what will happen to the portfolio. The paraplanner's talking points should thus describe the result as a hypothetical shock.